The `outlook` host argument of `build-manifest.mjs`, a script in Anthropic's claude-for-msft-365-install plugin, generates the Outlook manifest for the Claude Office add-in as a separate file, `manifest-outlook.xml`. It takes the same provider keys as the `office` manifest built for Excel, Word and PowerPoint. One more key, `graph_client_id`, is added only if the organization is not using Anthropic's app via the consent URL.

```bash
node "${CLAUDE_PLUGIN_ROOT}/scripts/build-manifest.mjs" outlook manifest-outlook.xml \
  <same provider keys as the office manifest> \
  graph_client_id=<value>   # only if NOT using Anthropic's app via the consent URL
```